Someone who opens a pull request from a fork could end up with a federated Anthropic token if a GitHub Actions Workload Identity Federation rule is too broad. A federation rule determines which workflow runs can authenticate to the Claude API, so its `match` block should be as narrow as the use case permits. The risky setting covers all repositories in the organization and, lacking a `ref` constraint, fork-triggered `pull_request` runs too: `subject_prefix` set to `repo:your-org/*` with nothing else.